So that clients can test Claude against their own systems and data ahead of deployment, secure sandbox environments were planned as part of the Anthropic–HCLTech partnership. According to what Anthropic announced on October 21, 2026, forward-deployed engineers from HCLTech would set them up, working through the company's dedicated Anthropic Business Unit and Center of Excellence.